An administrator reviewing the redirect URIs of the Entra app registered for the local Microsoft 365 connector in Claude Desktop on 3P may find `msauth.com.anthropic.claudefordesktop.helper://auth`. Claude Desktop makes no use of that entry, so it should be deleted. What the registration does need is the broker redirect URI for every operating system that the organization deploys to. Those URIs, together with devices that satisfy the broker requirements, are the setup for brokered sign-in through the OS identity broker.